**Claude Code among the four feature groups on Google Cloud**

Claude Code works with a Google Cloud project through Claude Models on Google Cloud (Anthropic managed), the Claude API that Anthropic runs and Google Cloud bills. It is one of four feature groups in that offering. The others are the Messages API features (with the Models API), Claude Managed Agents, and administration and compliance, which covers workspaces, user profiles, reporting and compliance APIs, encryption keys and data handling options. Setup steps and feature availability for Claude Code are at https://code.claude.com/docs/en/claude-models-on-google-cloud-anthropic-managed.